**Q: I tried joining `claude_tag_user_id` from the cost report against our claude.ai user IDs and nothing matches. What format are the IDs in this response?**

The join fails because `claude_tag_user_id` is a Slack user ID, not a claude.ai user ID. It identifies the member that Claude Tag (Claude in Slack) usage is attributed to. Example identifiers in a response from the legacy Claude Enterprise report `GET /v1/organizations/analytics/cost_report` look like this:

- `organization_id`: `"org_013FP9SaFPBg7Kw7fetjn6cF"`
- `rbac_group_id` (a team): `"rbac_group_012rppKaSVsmTo6NqRDXQXNF"`
- `claude_tag_user_id`: `"U0123ABCDEF"`
- `slack_channel_id`: `"C0123ABCDEF"`

The last three are populated only when their dimension is in `group_by[]`, and `claude_tag_user_id` cannot be combined with `group_by[]=rbac_group_id` or the `rbac_group_ids[]` filter. The endpoint needs a Claude Enterprise plan and a `read:analytics` key; new integrations should use `GET /v1/organizations/analytics/cost`.